**`audience` in a federation rule's `match` (Claude Admin API)**

`audience` is a key of the `match` dictionary given to `client.beta.organization.federation.rules.create()` in the Anthropic Python SDK. It sits beside `claims`, at the top level of `match`. Setting it to `"https://api.anthropic.com"` in a workload identity federation rule for GitHub Actions places a duty on the other side: the workflow has to request that exact audience for its token.

```python
match={"audience": "https://api.anthropic.com",  # the workflow must request this audience
       "claims": {"repository_id": "<repo-id>", "repository_owner_id": "<owner-id>",
                  "ref": "refs/heads/main", "event_name": "push"}}
```